A 409 `conflict_error` from the Claude API's beta Update a Telemetry Destination endpoint (`POST /v1/organizations/telemetry_destinations/{destination_id}`) means that another request changed the destination while the update was running. A telemetry destination is an organization's OTLP/HTTP target for OpenTelemetry spans. To recover from the error, read the destination again and then retry the update.